**I assumed Claude projects stop at 20 files like chats do. Should I merge my documents to stay under that?**

You don't need to merge them for that reason. The 20-file cap applies to chat uploads. A Claude project accepts an unlimited number of files, on the condition that their total content fits within Claude's context window, meaning the amount of content Claude can work with at once. The per-file size limit is tighter in projects, though: 30MB per file, compared with 500MB in a chat. Merging could therefore push a file over the limit. Additional token limits may also apply based on the length of the extracted content.